**Q: What format do the early steps of the clinical-trial-protocol skill save their output in?**

Steps 0 and 1 write JSON. The clinical-trial-protocol skill in Anthropic's anthropics/healthcare repository stores its analysis data in files called waypoints, kept in the `waypoints/` directory. The JSON waypoints from Step 0 (initializing the intervention) and Step 1 (researching similar protocols) hold structured data for programmatic access. The skill describes them as small, at 1-15KB, and as easy to parse and reference. Among the JSON files in the directory are `intervention_metadata.json`, for intervention info and status, and `01_clinical_research_summary.json`, for similar trials, FDA guidance and recommendations.